Two files come out of drafting a sell-side Confidential Information Memorandum with Anthropic's Investment Banking plugin. One is an Excel appendix, kept separate, that carries the detailed financials. The other is the memorandum as a professionally formatted .docx Word file, which has the charts and exhibits embedded inside it. This pairing is the output defined by the plugin's cim-builder skill.